Asked to clean up the legal team's workspace, an administrative assistant finds folders for disputes that ended some time ago. Removing them looks like an easy way to shorten the listing.

He should keep them. The folders belong to the Litigation Counsel Plugin (`litigation-legal` in the anthropics/claude-for-legal GitHub repository), and the plugin's `matters/_README.md` is direct about closed matters: "Stay here. Don't delete." Its stated reason is that closed matters are "the training set for portfolio judgment." The ledger, `matters/_log.yaml`, likewise covers all matters, including closed ones.

Deleting is also unnecessary for keeping status reports focused. The `/portfolio-status` command filters closed matters out of active rollups by default, and `/portfolio-status --all` includes them when someone wants them. He leaves each closed matter's folder, with its `matter.md` and `history.md`, in `matters/`.